A researcher who cannot state which result means "go" and which means "pivot" or "stop" lacks clear go/no-go criteria, and that gap is a warning sign. The same holds for someone who intends to "start with the easy stuff" and so avoids testing risks, or who argues that high-risk assumptions will "probably work out." These three behaviors appear among the warning signs in the risk assessment skill, Skill 2 of scientific-problem-selection in Anthropic's bio-research plugin.